**Q: I see just one settings endpoint for Zoom whiteboards, the one for sharing. Is that really the whole Settings group?**

Yes, the Settings tag of the Zoom Whiteboard API contains a single operation, according to the Whiteboard reference in the Zoom plugin, a partner-built Claude plugin in Anthropic's knowledge-work-plugins repository:

```
PATCH /whiteboards/{whiteboardId}/share_setting
```

Its operation ID is `UpdateAWhiteboardShareSetting`, and it updates a whiteboard's share setting. The method is PATCH, the whiteboard is identified by `{whiteboardId}`, and the last path segment is `share_setting`, singular and with an underscore. With one operation, Settings is the smallest of the API's 8 tags.